**Bug? I sent `thinking: {"type": "adaptive"}` to Claude's Messages API and the thinking string came back empty.**

That's expected. The text of Claude's thinking, its reasoning before the answer, is hidden by default. A request to `claude-opus-5-6` with that setting can return content shaped like this:

```json
{
  "content": [
    {
      "type": "thinking",
      "thinking": "",
      "signature": "EosnCkYICxIMMb3LzNrMu..."
    },
    {
      "type": "text",
      "text": "**Apply the 25% discount first, then the $15 coupon.** You'll pay **$81.00**. ..."
    }
  ]
}
```

The empty `thinking` string doesn't mean Claude skipped reasoning. The `signature` is an encrypted copy of the full thinking, and the `text` block after it holds the answer. To get a readable summary in the block, add `"display": "summarized"` to the `thinking` object.